Two different errors in one afternoon left a developer at a solar-installation scheduler unsure which port to pick. She was connecting a self-hosted Claude Managed Agents server to company email so that risk detection could send alerts about high-risk sessions. Her first try used `465` for `mail.port`, and her second pointed at another relay. The log showed one message for each:

```text
mail.port: 465 is a port for TLS from the first byte
the server does not offer the upgrade
```

The first message rules out port `465`, and the replacement is port `587`. The second refers to STARTTLS, the step that upgrades an open mail connection to TLS; the fix is a mail server or port that offers it. Both are mail errors, so the `check-mail` command reports them too. She restarts the server after correcting the setting.